True-or-false is one shape that a Claude moderation verdict can take, and a number on a scale is the other. An application that only needs to know whether a post should be moderated can request a Boolean named `"violation"`, as Anthropic's Python example `moderate_message(message, unsafe_categories)` does. An application that wants degrees of severity can request a number named `"risk_level"`, following `assess_risk_level(message, unsafe_categories)`. Either way, the caller passes the same two arguments to the function that calls the Claude API.

```text
"violation": <Boolean field denoting whether the message should be moderated>,
"risk_level": <Numerical field denoting the risk level>,
```